# Troubleshooting: inference connection problems after Claude Desktop v20.24353.0

These entries cover third-party (3P) deployments of Claude Desktop that updated to v20.24353.0 (2027-01-05).

## An error appears when model requests go to the gateway

**Possible cause:** the gateway answers with a redirect. This release made Claude Desktop show an error when a gateway redirects model requests to a different host, to a different port, or from `http` to `https`.

**Fix:** find the final address that the redirect leads to and put it in the provider's base URL setting, for example `inferenceGatewayBaseUrl`. On devices still waiting for the update, make this change before updating.

## Sessions and scheduled tasks do not start after launch

**Possible cause:** the device sets a bootstrap URL and also its own inference connection. The release changed how such devices behave. Once the organization's server has named a connection that differs from the device's own, sessions and scheduled tasks cannot start after a launch until the server sends a valid connection.

**Fix:** confirm that the device can reach the server and that the server is sending a valid connection. The server needs to stay reachable from then on.

## Effort is lower than it used to be

**Possible cause:** the model name is one that the app cannot match to a Claude model, such as a gateway alias. For those names the release changed the default effort to Medium, which was often lower than the earlier default.

**Fix:** there are two settings, each for a different goal.

* To have the default model begin at another level, set `defaultModelEffort`.
* To let users choose a level themselves, set `behavesAs` on that model's entry in `inferenceModels`.